**Two consoles, one order: where each step happens when a workspace gets a limited AWS KMS key**

Giving a Claude Platform workspace access to a workspace-limited key involves both Anthropic and AWS. The key is a customer-managed encryption key (CMEK) in AWS KMS whose policy lists allowed workspaces by compartment ID. One rule fixes the sequence: the compartment ID must be in the key policy before the key is attached to that workspace.

**On the Anthropic side, first.** If the workspace is new, create it without the key, since the policy has to be updated before any attachment. Then obtain its compartment ID. Someone working in the Claude Console opens the Data retention page (https://platform.claude.com/data-controls/retention), picks the workspace from the dropdown menu at the top, and copies **Compartment ID** under **Encryption key**. A script can call the Get Workspace endpoint and read `compartment_id` instead.

**On the AWS side, second.** Add the ID to your key policy JSON, then open the key in the AWS KMS console (https://console.aws.amazon.com/kms). The policy is on the **Key policy** tab. When **Switch to policy view** is offered, click it. After that, **Edit** lets you put the new JSON in place of the old, and **Save changes** commits it.

**Back on the Anthropic side, last.** Attach the key to the workspace.

When different people administer the two systems, the handoffs follow from this order. The Anthropic administrator sends the compartment ID, and waits to attach the key until the AWS administrator confirms that the policy is saved.